Four department heads have each pitched an AI trial to Priyanka, a finance business partner at a publishing group, and every pitch promises to "make things more efficient". She needs a consistent way to compare them. The first of two critical guidelines for choosing a pilot in Anthropic's Enterprise AI Transformation Guide is to evaluate candidates against clear ROI, or return on investment.

The guide names what to measure. Potential business impact should be stated in specific terms like cost reduction or time savings. Technical feasibility is weighed next, along with user receptivity or process disruption. Resource requirements count too, and they include both technology costs and implementation effort. Priyanka can send each pitch back with those headings, asking for hours or money saved in place of a general promise, and for the effort of implementation as well as the price of the technology.